# The Five-Level Dependency Map of a Month-End Close

Sequencing is one of the purposes of the close-management skill, found at `finance/skills/close-management/SKILL.md` in Anthropic's knowledge-work-plugins repository. The skill manages the month-end close with task sequencing, dependencies and status tracking. It is meant for planning the close calendar, tracking progress, identifying blockers or ordering activities by day, and its frontmatter carries `user-invocable: false`.

Its dependency map sorts tasks by what must finish before the next task can begin. There are five levels, and each depends on completion of the one before it.

Level 1 has no dependencies, so its tasks can start immediately at T+1, the first business day after month-end. They are recording cash receipts and disbursements, retrieving the bank statement, payroll processing and accrual, the fixed asset depreciation run, prepaid amortization, accounts payable (AP) accrual preparation and intercompany transaction posting.

Each Level 2 task has a named input. Bank reconciliation needs cash entries and the bank statement. Revenue recognition needs finalized billing and delivery data. The accounts receivable subledger reconciliation needs all revenue and cash entries, while the AP one needs all AP entries and accruals. FX revaluation waits for all foreign currency entries to be posted, and the remaining accrual journal entries require a review of all source data.

Level 3 contains all balance sheet reconciliations, which need every journal entry posted, and intercompany reconciliation, which needs both sides posted. Adjusting entries from reconciliations and the preliminary trial balance sit there too.

At Level 4 are the tax provision, which needs pre-tax income finalized, the equity roll-forward, consolidation and eliminations, draft financial statements and preliminary flux (variance) analysis. Level 5 ends the map with management review, final adjustments, the hard close and period lock, the financial reporting package and forecast updates.